**Picking a Zoom plugin skill for embedded meetings or custom video**

A developer who wants Zoom meetings embedded in an app is sent to `zoom-meeting-sdk`, while one wrapping a real Zoom meeting in a custom web UI is sent to `zoom-meeting-sdk-web-component-view`. Custom video experiences on Web, React Native, Flutter, Android, iOS, macOS, Unity or Linux belong to `zoom-video-sdk`, and `zoom-ui-toolkit` adds pre-built UI components for Video SDK. An app running inside the Zoom client uses `zoom-apps-sdk`. These pairings come from the "Choose Your Path" table of `zoom-general`, a skill in the Zoom plugin of Anthropic's knowledge-work-plugins repository.